Product Description is one of three parts of the Description competency in the AI Fluency Framework, taught on Claude Academy. It means being specific about the outputs needed from Claude for each task in a project. The details it covers include format, style, length and level of detail. The other two parts, Process Description and Performance Description, deal with Claude's approach and its behavior instead of the output.